**What is Mary in the Claude Marketplace?**

Mary is a plugin listed in the Claude Marketplace at claude.com/marketplace/plugins/mary. Its tagline reads "Organise, extract, draft, and verify the facts of your matter." The listing describes it as a way to extract, interrogate and verify the complete fact record of a matter directly from Claude, so the user works with those facts from within Claude itself. The tagline names four activities: organising, extracting, drafting and verifying. The longer description adds interrogating, which means putting questions to the fact record. The listing page carries an "Add to Claude" link.